An engineer at a logistics company is building an internal archive of how staff work with Claude. Much of that work happens in Claude Code and Cowork on employees' laptops, and so far he has been asking people to paste their conversations into a shared folder.

The Compliance API returns transcripts of Cowork and Claude Code sessions that run on users' machines. These local session endpoints launched on August 11, 2026, in beta for Claude Enterprise organizations, and left beta for Cowork and Claude Code sessions on August 26, 2026.

```
GET /v1/compliance/apps/sessions/local
GET /v1/compliance/apps/sessions/local/{session_id}
GET /v1/compliance/apps/sessions/local/{session_id}/messages
```

The first call lists sessions across the organization, the second retrieves one session's metadata, and the third returns its transcript. His archive job can list sessions and then fetch the messages for each one, using the organization's existing Compliance Access Key with the `read:compliance_user_data` scope.